**Q: We've moved plenty of numbers between carriers, but this one is portable and still hasn't switched over. My understanding is that telnyx-porting-in covers exactly this. Right?**

That's right, provided the port is an inbound one. The `telnyx-porting-in` skill in the Telnyx AI plugin, a listing in the Claude marketplace, is a Telnyx diagnostic for inbound number porting. Its description states the case as "A portable number has not moved to the new carrier." Like the plugin's `telnyx-messaging` and `telnyx-numbers` skills, `telnyx-porting-in` is labeled an offline diagnostic.